**Passwords in past commands can reach another conversation**

A password or key that appeared in a command during one session can become visible to Claude in another, starting with version 20.24353.0 of Claude Desktop on third-party (3P). From that release Claude receives tools' input, including commands and the text of files it wrote, and the app's masking catches only some secrets. Claude also sees the messages from both sides, attachment names, pasted or otherwise added text, and tool names with file paths, though not what the tools returned. All of this arrives through the search of other chats and tasks.